Less context spent and a more efficient ranking of documents for retrieval: these are the gains on offer when a traditional retrieval-augmented generation (RAG) method is replaced with a more advanced one. They matter to anyone using Claude to explore a big body of documents, such as a firm's archive of leases and contracts. The RAG approach that provides them, in which Claude ranks short summaries of the documents, is called summary indexed documents.